A bioprocess scientist tracks a culture run using single-cell staining data from one colleague and solution measurements from another. He asks whether these quite different files have dedicated parsers.

They may, depending on the software that made them. The instrument-data-to-allotrope skill in Anthropic's Bio-Research plugin lists two native allotropy parsers for flow cytometry: BD Biosciences FACSDiva, with the Vendor enum value `BD_BIOSCIENCES_FACSDIVA` and .xml files, and FlowJo, with `FLOWJO` and .wsp files. For solution analysis it also lists two: Roche Cedex BioHT, `ROCHE_CEDEX_BIOHT`, with .xlsx files, and Beckman Coulter Biomek, `BECKMAN_COULTER_BIOMEK`, with .csv files. The Vendor enum value is the name passed to the allotropy library in code. A FlowJo .wsp file and a Cedex BioHT .xlsx file would each match a native parser, the skill's highest-fidelity tier.